The agent loop for Claude's computer use tool (`computer_toolset_20260801`) alternates two steps with no input from the user in between. In the first step, the application executes the requested desktop actions and returns their results. In the second, the model, for example `claude-opus-5-6`, analyzes those results to determine whether the task is finished. A new response with `stop_reason` set to `tool_use` sends the application back to the first step. A text response addressed to the user ends the task.